Mei leads a platform team whose leadership cares about how often releases ship and how one week compares with the one before. The stock reporting prompt she found looks only at "the last sprint" and is filled with someone else's numbers.

That prompt is the Claude Code ROI report generation prompt in the GitHub repository anthropics/claude-code-monitoring-guide, and the guide gives five tips for customizing it:

- Adjust the metrics JSON, the block of Claude Code figures embedded in the prompt, to match actual telemetry data.
- Add team-specific context in the prompt.
- Request specific time periods, for example "for June 1-7, 2025".
- Include additional metrics like error rates or deployment frequency.
- Ask for comparisons with previous periods.

Mei edits the text she passes to `claude -p`: she swaps in her team's figures, adds deployment frequency, names the week she wants, and asks for a comparison with the previous one.